The brand manager of a cruise line knows how her company ranks in web search, but travelers increasingly ask AI chat tools for suggestions, and she has no number that shows whether her brand appears in those answers.

JHorizon, a proprietary product of the Milan-based data and AI company JAKALA, addresses that gap. As Anthropic's case study describes it, JHorizon measures how visible client brands are inside generative AI engines and produces a score called the Findability Index. Clients use the Findability Index as a recurring KPI, a key performance indicator tracked over time. The need arose because generative AI engines were displacing traditional search as the way customers find brands, and JAKALA's clients had no established way to measure their visibility there. JHorizon sits on JAKALA's Claude-based stack.